Amara, a clinical data coordinator, has been pasting paragraphs from Medidata's help pages into Claude one at a time so that she can ask follow-up questions. She would like Claude to reach that material itself.

The Medidata connector in Claude does this, and she can connect it as an individual user:

1. Navigate to Settings > Connectors in Claude.
2. Find "Medidata".
3. Click "Connect".
4. Follow the authentication instructions.

These steps differ from the route for Organization Owners on Team and Enterprise plans, who add the connector for their team under Admin settings > Connectors. Once connected, Amara can use Platform Help, the service that gives Claude access to Medidata's Knowledge Hub documentation and FAQs, because it is available to all Medidata platform users. Site Ranking requires an Intelligent Trials/Study Feasibility subscription.